**Q: Am I right that the false positive filtering file for the Claude Code Security Reviewer Action belongs in git with our code, and that security should sign off on it?**

Correct on both counts. The documentation in anthropics/claude-code-security-review lists version control as a best practice: track changes to your filtering instructions alongside your code. It also lists team review: have your security team review and approve the filtering instructions. The file in question is the plain-text set of criteria, passed through the `false-positive-filtering-instructions` input, that tells the action which findings to filter out as false positives. The example path in the documentation, `.github/false-positive-filtering.txt`, is a file that your workflow references by that path.